One flagged message rarely tells the whole story for a grant-writing agent that works through many steps. Its developer, who runs it on Anthropic's Claude Managed Agents service, wants to find the session that the message came from, but one of her reads returns a 404 error.

On Claude Platform, the Safety Cases API (beta, within the Compliance API) reads the flagged messages that a Safety Case lists. For a message from a Claude Managed Agents session, the session's ID is read from `details.content`, in the same way as from a Transcript file. A Transcript file is a message file that Anthropic writes to the workspace's Case bucket, if the workspace has one.

Some flagged messages from these sessions return a 404 error on read. For those, she gets the session's ID from the Transcript file in the workspace's Case bucket.